After three months of paid campaigns, Tomasz, who owns two fitness studios, has a nagging suspicion. Money is going out, the sign-up numbers in his reports look doubtful, and the ad wording no longer sounds like his business. The listing for the Adspirer Advertising Agent, a Claude marketplace plugin that runs ad platforms from Claude through Adspirer's hosted MCP server, describes a capability for each of these worries. Per that listing, the plugin can find wasted spend, which speaks to his fear of paying for ads that bring nothing. It can audit conversion tracking, meaning it checks how actions such as sign-ups are recorded. It can also write on-brand ad copy, text that matches the voice of his studios. Tomasz could work through all three from Claude.